To stop a hotel housekeeping scheduler from re-reading the room roster, a developer drafts a permanent rule for its Claude API system prompt. Her estimate of the benefit counts only the avoided reads.

The estimate is missing a term. A standing directive is text that rides every request, so its tokens are paid for on every request, including those where it changes nothing. The accounting is:

```
net saving = cost removed by the behavior change
             - cost of the directive's own tokens
```

The second term should use the real cache-adjusted price: tokens read from the prompt cache are charged at the cache-read rate, which differs by model, so she takes it from the rate card for the model in use.

The rule is worth keeping only if the net is positive. One measured 650-character directive changed behavior as predicted and still only tied on cost.